Different line items call for different ways of splitting a variance. Revenue or cost of goods can be split by price and volume, a blended rate such as gross margin by rate and mix, payroll by headcount and compensation, and operating expense by spend category. Those four decomposition techniques (price/volume, rate/mix, headcount/compensation and spend category) make up the set described in variance-analysis, a skill in Anthropic's finance plugin from the anthropics/knowledge-work-plugins repository on GitHub.